# Review notes on a rollout plan: in-app Google sign-in for Claude Desktop on 3P

The plan covers Claude Desktop on 3P with Google Cloud's Agent Platform (formerly Vertex AI). The project belongs to a Google Workspace organization, and users are federated to the company's identity provider (IdP) through Cloud Identity.

> "Step 1: Request the OAuth client from Anthropic."

Remove this step. Anthropic does not provide or operate an OAuth client for in-app Google sign-in. The team creates one in its own Google Cloud project and ships the client ID and secret in the managed configuration.

> "Step 2: Schedule a preparation visit for each laptop."

This is unnecessary, as in-app Google sign-in has no per-device preparation.

> "Step 3: Set the consent screen to External and start Google verification."

Change this to **Internal**, under **APIs & Services → OAuth consent screen** in the project where Claude models are enabled. An Internal app is restricted to users in the Workspace and skips Google verification regardless of its scopes, and it is strongly recommended for enterprise deployments. **External** is mandatory only for a project outside a Workspace organization. There, verification comes into play because the flow requests the sensitive scope `https://www.googleapis.com/auth/cloud-platform`, and the app cannot be published beyond test users until it goes through Google's OAuth verification process.

> "Step 4: Tell users which account to pick on Google's screen."

Consider the optional key `inferenceVertexOAuthLoginHint` instead. With it set, Google bypasses its account chooser and sends the user directly to the federated IdP, with the user's identity already filled in.